**Q: QuickDesign skill: what wording gets me a clip with no speech, no questions asked?**

The QuickDesign CLI skill, published as `quickdesign` in the anthropics/claude-plugins-community repository, lists several strong signals for a silent video: "OOTD reveal", "motion only", "no audio", "B-roll" and "Pinterest aesthetic". Asking for a reel that animates static images counts too. When your request contains one of these, Claude goes ahead with the silent format and does not raise the spoken-or-silent choice through the `AskUserQuestion` tool. That question is reserved for ambiguous briefs like "UGC video", "promo video" or "ad video", which could mean either a speaking creator or a motion-only beat.